A logistics company runs services in Go, Java, PHP and C#. Its Go team wants the server to judge each of their agent's tool calls but finds no matching option in the installed SDK.

The option is the `auto` permission policy in Claude Managed Agents. Each typed SDK has a type for it, starting at a specific version:

| SDK | Version | Code |
|---|---|---|
| Go | 1.72.0+ | `OfAuto: &anthropic.BetaManagedAgentsAutoPolicyParam{}` in the `PermissionPolicy` union |
| Java | 2.63.0+ | `.permissionPolicy(BetaManagedAgentsAutoPolicy.builder().build())` |
| PHP | 0.48.0+ | `permissionPolicy: BetaManagedAgentsAutoPolicy::with()` |
| C# | 12.48.0+ | `PermissionPolicy = new BetaManagedAgentsAutoPolicy()` |

A Go SDK older than 1.72.0 explains the missing option. The team can upgrade, or build the request with cURL or `ant`, where the policy is written as `{"type": "auto"}`. The same two choices apply to the other three languages on releases below the listed versions.